A warehouse supervisor oversees her crew's spending in Navan but does not run the company's finance system. One of her drivers has a fuel receipt that still needs to go with its charge. Both want to know whether the Navan plugin for Claude has tools labeled for people like them.

The marketplace listing shows three manager tools and one expense tool with the user prefix:

```
expense___manager_searchTransactions
expense___manager_getTransactionDetails
expense___manager_updateTransaction
expense___user_attachReceiptToTransaction
```

The manager tools are named for searching transactions, getting a transaction's details and updating a transaction, which matches the supervisor's work. The user tool is named for attaching a receipt to a transaction, which is the driver's task. It is the only listed tool that starts with `expense___user_`. These four come last in the Tools list at claude.com/marketplace/plugins/navan.